`AnthropicApiException` and `AnthropicIOException` are two exceptions that the Anthropic C# SDK throws when a call to the Claude API fails. The first means that the API returned an error response. The second means that the SDK couldn't connect to the API. Both types extend `AnthropicException`, which is also the base class of every other exception that the C# SDK defines.